A quoting manager asked for a line based on an older part's model and finds it was modelled from scratch.

In Claude for Manufacturing's `rfq-to-quote`, path B adapts a prior model. A line falls back to C2, built from the drawing in a fresh new document, when:

- the prior model is not on file, cannot be found, or the user cannot open it
- it has unresolved unsaved changes
- a drawing change is not a driving parameter
- regeneration failed
- the read-back does not match the drawing

The geometry estimate then shows:

```
geometry_path: C2
origin: built_from_drawing
base_model_ref: null
```

The fallback and its reason come first in `questions_for_estimator`, so they are seen at Gate 3. Having no Fusion at all is not a path B fallback; it leads to a hand-entered feature list from the drawing, or no design step.